Kwame, a contractor adding live help to a museum's ticketing site, sees "SDK initialized successfully" in his console, yet no shared session has begun. He wonders what step is still missing.

Initializing the Zoom Cobrowse SDK and starting a session are separate steps. According to the get-started guide in the partner-built Zoom plugin for Claude, the customer page first fetches a JSON Web Token (JWT) from the developer's own token server. That server exists because JWT signing must happen server-side to protect the SDK Secret. The page then passes the token as `sdkToken` to `start` on the session object that `ZoomCobrowseSDK.init` handed to its callback:

```javascript
const { token } = await response.json();
session.start({ sdkToken: token });
```

Here `response` is the reply from Kwame's token server. He needs both pieces in hand, the session from a successful init and the token, before making the call.